A company offers a free service to the public, and the people who use it never get to send prompts to the model. Neither detail makes the work internal, because the deciding point is that people outside the business use the service. When the company links the AWS account or Google Cloud project behind it and Anthropic's Verification Portal asks what the account is for, the correct selection is **Customer use**.